# `PreToolUse` input for command hooks

`PreToolUse` is the Claude Code hook event that fires before a tool call executes. For a command hook, meaning a handler that runs as a shell command, Claude Code writes the tool input to the process's stdin as JSON. A Bash call that would delete a build folder arrives like this, with further fields omitted:

```json
{ "tool_name": "Bash", "tool_input": { "command": "rm -rf /tmp/build" }, ... }
```

The `tool_name` field identifies the tool, and the shell command itself sits at `tool_input.command`.